Which result does a developer see after modifying `context_management` or `output_format` between two turns while model, system prompt and tools stay identical? Not one of the four `*_changed` types. These two settings, along with `tool_choice`, `thinking`, `output_config` and the active `anthropic-beta` header set, affect the prompt and should hold steady through a cached conversation's lifetime. When one of them differs, cache diagnostics on the Claude API sets `cache_miss_reason.type` to `unavailable`.